The scheduled tasks permission, which custom roles can give to a user in a Claude Enterprise organization, is one lever for stopping that user's cloud scheduled tasks. Taking away any custom roles that grant it stops new runs, and so does removing the user from the organization. These steps matter because being blocked by the IP allowlist (beta) doesn't keep a user's scheduled tasks from starting runs.